**Q: Why does Anthropic ship new products as open betas?**

Anthropic gives three reasons for launching new products in open beta: it gets to experiment, it gets to iterate, and it gets to hear feedback from users. The company explains this as part of its approach to user safety. It expects new types of potential harm to show up as people get new ways to interact with Claude, and it is experimenting with additional safety features alongside its existing model safety work. Anthropic says that what users report about those measures plays a key role in improving its safety systems.